**Design note: keys and labels for a skill usage table**

This note covers a table that stores rows from the Claude API's Get Skill Usage endpoint (`GET /v1/organizations/analytics/skills`), available to Claude Enterprise organizations through an API key with the `read:analytics` scope. The requests group by `rbac_group_id`. The design separates identifier columns, used for joins, from label columns, used only for display.

**Skill columns.** `skill_name` is a string on every row and serves as the skill identifier. It is not always readable: user and organization skill types and plugin-delivered skills can appear as an opaque skill id, since usage reports generally withhold their user-defined names. `skill_display_name` is stored beside it as a nullable label. It resolves for organization-shared skills and for skills delivered by the organization's own plugins, which covers its plugin marketplaces and its library. Views show the label when it exists and fall back to `skill_name`.

**Plugin column.** `plugin_id` identifies the plugin that the skill came from, in the form the Plugins API returns, so it can be joined to data from that API. The column is nullable because the field is null when the plugin isn't known and also for Anthropic's plugins. Queries use an outer join, and they do not read a null as proof that a skill has no plugin.

**Group columns.** `rbac_group_id` is present only when the request grouped by it. The value is tagged (`rbac_group_...`) and matches the spelling in the spend-limits API. `rbac_group_name` comes alongside it when name resolution is available, but turns null if the group has been deleted or its name could not be resolved. The id remains the stable key, and the name is a display column only.